**Q: We now have several versions of the same Claude prompt, and the team argues about which one to ship. How do evals help us pick, and do we have to stop once we have a winner?**

A prompt evaluation workflow produces an objective score for each version: you run the version through Claude on your test inputs, a grader scores the responses, and you average the results. You can then compare those scores across iterations.

The Claude Academy course on Claude with Amazon Bedrock describes two ways forward. You can use the version with the best performance, or you can continue iterating to find even better approaches. In the course example, prompt v1 scored 7.66 and prompt v2 scored 8.7, so you could adopt v2 or revise the prompt again and score the next version.